Approval for an Anthropic verification program does not put it to use straight away. Before anyone can use it, the organization has to assign what it received to a group of its own people. The item that Anthropic issues after a successful application is called a "program," and in the Claude Console it reaches people through workspaces, automatically in cases like the Cyber Verification Program and by assignment in others.